**Claude Tag outbound traffic in an Anthropic-hosted environment**

Claude Tag, when its sessions run in an Anthropic-hosted environment, connects to an organization's services from Anthropic's network. The source addresses of those requests are Anthropic's published outbound IP addresses. Only two protocols are available for the traffic: HTTP and HTTPS. Both the address origin and the protocol limit are stated for Anthropic-hosted environments, while sessions behind a self-hosted Agent Proxy have a different origin for the requests that the proxy forwards.